Can a single Claude API call start with one model and finish with a different one? It can when the first model refuses and the API retries the request on another model as part of that same call. In a streamed response the switch is not limited to the beginning, since words from the first model may already have been delivered when the replacement takes over. The feature responsible is server-side fallback, a beta offered for supported models on the Claude API and on Claude Models on Google Cloud (Anthropic managed) through the beta header `server-side-fallback-2026-07-01`.